**Q: What if none of the multiple-choice answers in `/claude-api build-eval` fits my case?**

Use "Other". The questions come through the `AskUserQuestion` tool, which automatically appends a free-text "Other" option, so you can type an answer of your own. Because the tool supplies that option, the assistant has no need to write one into the list, and the workflow tells it not to. As for the rest of the format, `/claude-api build-eval` batches up to four related questions into one call, and each question offers two to four concrete options with the suggested one first, labelled "(Recommended)". When the tool isn't available, as in headless runs, you get one short question at a time.